**Q: I believe the Drive copy endpoint can duplicate Google Workspace files too, not just uploaded ones. True? And can I get file IDs ahead of time?**

True, and yes. According to the google-drive-api skill in the anthropics/claude-tag-plugins repository, `POST /files/{fileId}/copy` in the Google Drive API v3 works on Workspace files too. The body is a File resource describing the copy, usually `name` and `parents[]`:

```
POST /files/{fileId}/copy
Content-Type: application/json

{"name": "report", "parents": ["FOLDER_ID"]}
```

For IDs in advance, call `GET /files/generateIds`. It pre-allocates file IDs that later create calls can use, and it takes three params: `count`, `space` and `type`.